A failed attempt to change a member's organization role with the Claude API's Update User endpoint (`POST /v1/organizations/users/{user_id}`) may be one of the API's general HTTP errors, or it may carry a specific code. To check for the specific code, read `error.details.error_code` in the response body. The code listed for this endpoint comes with HTTP status 403 and is named `sandbox_egress_restricted`.